**Q: New to Claude Code keybindings. Every block wants a "context". What is that, and which ones matter day to day?**

A context tells Claude Code where a block of bindings in `~/.claude/keybindings.json` applies. These cover everyday work:

- `Global` applies everywhere in the app.
- `Chat` is the main chat input area.
- `Autocomplete` applies while the autocomplete menu is open.
- `Confirmation` covers permission and confirmation dialogs.
- `PermissionPrompt` covers a permission prompt you can report as unwanted, or a `Blocked by auto mode` prompt.
- `Task` applies while a task is running in the foreground.
- `Transcript` is the transcript viewer.
- `HistorySearch` is history search mode, which Ctrl+R opens.

A shortcut meant for typing prompts therefore goes in a `Chat` block, and one meant for the whole app goes in `Global`.